**Why Lakeview dashboard work calls for a dedicated skill**

Databricks dashboards have a JSON structure unique to them. That is the stated reason one skill in the Databricks plugin for Claude describes itself as mandatory for creating, updating or deploying Lakeview dashboards. The same description flags testing every SQL query as critical. The skill in question, built for making Databricks AI/BI dashboards, is `databricks-aibi-dashboards`.